At a career fair, a résumé-review kiosk displays how much of each visitor's allowance is left. The developer stored the limit in a separate table so that the screen could compare it with spending. Then one screen announced a $500 limit for a review meant to be capped at five dollars.

In Claude Managed Agents, the allowance is a session budget, a cap at which the session pauses instead of overspending. The `session.usage` event echoes the session's `budget` when one is set, next to `list_cost`, the session's tracked cost. The kiosk can read the limit and the spending from one event and retire its table.

Two details matter for the display. A budget's amount is in cents, so "500" is $5 and must be converted before it is shown as dollars. Also, the echo exists only for sessions that have a budget, so the code must handle its absence.